An agent that opens every Claude API call with the same long set of instructions makes the model process identical text over and over, which costs both money and time. Storing that text once and retrieving it on later calls reduces both. The first call pays for a write and subsequent calls pay for reads, each calculated from the model's base input price, with reads at a model-dependent fraction of it. The same approach works for documents and conversation history, and it is called prompt caching.